**Discernment as a part of AI fluency**

People who start using Claude tend to ask first how to describe what they need and how to share files and data safely. A harder question arrives once the tasks grow bigger and more complex: how do I know if Claude is right? Anthropic's Education Report "How people check Claude's work," published on Claude Academy, addresses that question under the name discernment, which concerns the accuracy and relevance of AI's outputs. The report ranks discernment among the most critical aspects of AI fluency. It also notes that discernment is harder to study directly, since it can take place outside the AI tool.

To learn about it, Anthropic used Anthropic Interviewer to ask 129 Claude Academy participants about recent work they had done with Claude and how they vetted its quality and accuracy. Most of them had used Claude daily for six months or longer, well above the general population. That makes the sample useful for cataloging good practice, and the report makes no prevalence claims beyond it.

Three patterns emerged from the interviews:

- Checking Claude's outputs usually involved validating them against external sources.
- A lack of domain expertise was the biggest barrier to discernment.
- Errors that were caught too late could spur creative new discernment habits.

The most confident discerners in the study shared one trait: a good toolkit. A discernment toolkit is a set of practices and workflows that a person uses to validate Claude's work. The report recommends identifying such a set as a person begins to use AI for more difficult and complex tasks.